A developer revives a recipe suggestion app that was shelved in early 2024. Its config points quick lookups at Claude Instant and longer meal plans at Claude 2.1, and he wants to know whether those choices still stand.

Neither is a sound choice on the Claude API. Anthropic retired the Claude 1 and Claude Instant models on November 6, 2024, so the Claude Instant setting names a retired model. On January 21, 2025, Anthropic announced the deprecation of Claude 2, Claude 2.1 and Claude Sonnet 3, which puts the meal-plan model on the deprecation list and makes Claude Sonnet 3 a poor replacement. To choose new models for both jobs, he can query the available ones through the Models API, which also validates model IDs.